A deal team looking at an extracted review grid needs to see which values a human has actually checked. The corporate-legal plugin in Anthropic's claude-for-legal repository meets this need in the Excel workbook written by its `tabular-review` skill, where each data column is accompanied by an initially empty column for the reviewer to mark. That safeguard, which makes the table's verification state auditable, is the `Verified` column.